**Troubleshooting: thinking blocks appear on Claude Sonnet 5.5 after thinking was turned off**

*Symptom.* A Messages API request to `claude-sonnet-5-5` sets `thinking={"type": "between_tools"}` and includes tools. The response still contains thinking blocks, and code that expects only text and tool calls mishandles them.

*Cause.* This is expected. Thinking is the reasoning that Claude does before it answers, and `"between_tools"` is the `thinking.type` value that turns it off on Claude Sonnet 5.5, at `high` effort or lower. The value removes up-front thinking, so Claude Sonnet 5.5 goes straight to its answer or first tool call with no reasoning blocks. Progress updates, however, are still delivered as thinking blocks. A request that has no tools returns only text.

*What won't fix it.* Changing the value to `"disabled"` on the same model doesn't work. Two values turn thinking off, `"disabled"` and `"between_tools"`, and each model accepts one of them or neither. Adding options to the `thinking` object doesn't work either, because it takes no field besides `type` once thinking is off.

*Fixes.*

1. Stay on Claude Sonnet 5.5 and check each block's `type` before handling it, so that progress updates are processed separately or skipped.
2. If the response must hold only text and tool calls, use a model that accepts `"disabled"`, such as Claude Haiku 5.5. With that value, Claude doesn't think at any point in the turn. Claude Haiku 5.5 and Claude Opus 5 accept `"disabled"` only at `high` effort or lower.

*Related check.* Effort keeps working after thinking is off. On a model with thinking turned off, the effort level still applies to the text and the tool calls that Claude produces.